**I'm building a multi-clip video in QuickDesign, and my habit is to upscale each clip as soon as it finishes so the final join is already high-res. Should Topaz go on every segment like that?**

The QuickDesign skill tells Claude to do the opposite with `topaz-video-upscale`, its Topaz upscaling model. The order it prescribes is to generate each segment at native resolution, concatenate (join) the segments into one file, and then run the upscale a single time on that final video. It gives two reasons for avoiding per-segment upscaling: it wastes credits, and it can introduce quality mismatches from one segment to the next.